# Design note: why Claude Code refuses two plugins that map to one folder

A Claude Code plugin id has the form `<name>@<marketplace>`, where a marketplace is the catalog that lists the plugin. On disk the id maps to a folder, with `.` and `@` written as `-`. Two different ids can therefore land on the same folder: `lint.rules@acme` and `lint-rules@acme` are identical after that rewrite. On macOS and Windows, ids that differ only in capitals collide as well.

Installing both would put one plugin's files in the other's folder, so Claude Code blocks the newcomer and the installed plugin keeps its files. The refusal applies to `claude plugin install`, to `/plugin`, and to an install suggestion in a session:

```text
"<plugin>" was not installed: it would share its folder with "<other>"
```

A variant of the line says `would share its saved data with`.

Who can resolve the conflict depends on how the two ids meet.

**The other plugin is already installed.** The user can choose between them. The message says `Only one of the two can be installed.` and names the `claude plugin uninstall` command, or the uninstall step in `/plugin`, that removes the existing plugin. Running it and installing again clears the way.

**Both ids arrive in a single install**, such as a plugin and a dependency it needs. Changing the install order doesn't help. A maintainer of the marketplace that lists the two plugins has to rename one of them. If the plugins come from different marketplaces, a maintainer of either marketplace can do it.